The Grafana (self-hosted) plugin for Claude Code, which connects to a live Grafana instance through the official Grafana MCP server, covers nine major tool categories. In the order its marketplace listing gives them, they are Dashboards, Datasources, Prometheus, Loki, Alerting, Incidents, OnCall, Navigation and Annotations.